**Troubleshooting: the Go compiler rejects `stream.GetFinalMessage()`**

*Symptom.* A program that uses the Anthropic Go SDK opens a Claude Messages API stream with `client.Messages.NewStreaming`, then calls `stream.GetFinalMessage()` to obtain the whole response. The build fails on that call.

*Cause.* The Go stream has no method of that name. In Go, the developer assembles the final message from the stream's events.

*Fix.* Declare an empty `anthropic.Message` before the loop and feed every event into its `Accumulate` method. Here `ctx` is a context and `params` is the `anthropic.MessageNewParams` value for the request.

```go
stream := client.Messages.NewStreaming(ctx, params)
defer stream.Close()
message := anthropic.Message{}
for stream.Next() {
    if err := message.Accumulate(stream.Current()); err != nil { log.Fatal(err) }
}
if err := stream.Err(); err != nil { log.Fatal(err) }
// message.Content now has the complete response
```

*What to verify after the change.*

- `message.Accumulate(stream.Current())` sits inside the `stream.Next()` loop, so each event reaches the message.
- The error that `Accumulate` returns is tested on every iteration.
- A second check, on `stream.Err()`, follows the loop. It reports errors from the stream itself and is separate from the check on `Accumulate`.
- `message.Content` is read only after both the loop and that second check. At that point it holds the complete response.

*Related case.* When the request involves tools that the program must run, the Go SDK has a beta streaming tool runner, created with `client.Beta.Messages.NewToolRunnerStreaming`. That runner builds each message itself and executes the tool calls, so the manual accumulation shown above is the pattern for the plain `NewStreaming` stream.